# Schema review: the chat history tables

The proposed schema backs a support assistant that combines message threads with Resumable Messages, a beta feature of the Claude API that lets paused turns continue from a token. The draft stores only a message ID per conversation and relies on the thread for everything else. Four changes are requested.

**Add a token column.** The thread holds the turn's complete blocks on the server, but the resumption token is the application's to keep.

**Add tables for the conversation and its complete blocks.** Server storage for a thread lapses long before the token expires, so a valid token can outlive the thread it came from. A local copy is what makes recovery possible. Resuming with the full conversation after a `thread_` error, whether in a new thread or without `thread`, requires `system`, `tools`, the earlier turns, the complete blocks, the same token and the same beta headers. A continue request leaves `system` and `tools` out, which makes them easy to forget, so store them too. Saving them also helps respect the limit on fields that can change, which a new thread does not remove.

**Drop the non-empty constraint on `content`.** Suppose a turn ends before any block is complete and the application chooses not to resume it. Its `assistant` message stays in the local conversation with empty `content`. The draft's constraint would reject that row.

**Add a container ID column, overwritten per response.** The assistant uses server tools. If a response in the turn returned a `container` object, every resuming request has to send the latest container ID. That includes resuming a `pause_turn` response, which carries `stop_details.resumption`, has no incomplete block, and lets the API run the server tool calls still missing results, skipped calls aside.